A managed security provider normalizes logs from all its clients' tools into the Open Cybersecurity Schema Framework (OCSF). One client uses Claude and wants changes to its attestations, people's recorded statements about recommended security controls, to land in that same pipeline. The analyst wonders whether these records need a private format.

Security posture events from the Compliance API Activity Feed can be mapped to OCSF. Anthropic's guide "Map Security posture events to OCSF" covers the mapping.

The input comes from `GET /v1/compliance/activities`, filtered with `activity_types[]=org_security_control_attestation_updated`. The request needs a Compliance Access Key that covers the organization, with the `read:compliance_activities` or `read:org_audit` scope. Each element of the response's `data` array is an activity. A recorded attestation carries fields including `id`, `created_at`, `actor`, `control` (the security control), `action` (what happened to the attestation) and `status` (the attestation's value, such as `accepted_risk`).